A phone goes missing on a train, and its owner is a member of a Claude Enterprise organization. The organization can close all of that account's sessions, on the phone and on every other browser and device, and drop all of its trusted-device registrations, so the person re-registers each browser, computer, or phone for sensitive actions. Content already saved on the phone stays there. The tool is the beta Admin API request `POST /v1/organizations/users/{user_id}/sign_out`, which needs a key with the `write:members` scope.